**What kinds of presentations or clients is theme-factory's Midnight Galaxy theme meant for?**

The theme-factory skill in Anthropic's anthropics/skills GitHub repository names five fits for Midnight Galaxy. Under the heading "Best Used For," the theme file reads: "Entertainment industry, gaming presentations, nightlife venues, luxury brands, creative agencies." The same file, `skills/theme-factory/themes/midnight-galaxy.md`, characterizes the theme as dramatic and cosmic, with deep purples and mystical tones intended for impactful presentations. A pitch deck for a game, a nightclub or a luxury label falls within the listed uses, as does work from a creative agency.